Before committing to a design, the maker of an astronomy stargazing app wants to see how one prompt comes back from Claude. Setting up a project for a single question feels excessive, and her terminal is already open with `ant`, the Claude API's command-line tool, installed and authenticated.

The subcommand `ant messages create` calls the Messages API. Three flags describe the request: `--model` names the model, `--max-tokens` sets the token limit, and `--message` carries the message with its role and content. A minimal first request to `claude-opus-5-6` looks like this:

```bash
ant messages create \
  --model claude-opus-5-6 \
  --max-tokens 1024 \
  --message '{role: user, content: "Hello, Claude"}'
```

The CLI builds the request body from those typed flags, so there is no JSON body to write by hand. She can swap the greeting for her question about constellations. The response is the full API object.